**Q: Before we roll this out, what will developers see on screen when Claude Code recommends one of our plugins?**

When one of the plugin's `relevance` signals in `marketplace.json` matches during a session, a tip appears below the spinner while Claude is responding. For a `terraform-helpers` plugin with the topic `Terraform`, it reads:

```text
Working with Terraform? Install the terraform-helpers plugin:
/plugin install terraform-helpers@your-marketplace
```

When a `cwd` signal, which tests the working directory, matches at session start, a one-line notification appears before the first message:

```text
plugin suggestion: terraform-helpers@your-marketplace · /plugin
```

Both require an allowlisted marketplace and a plugin that isn't installed yet. Both stop when the user or project sets `spinnerTipsEnabled` to `false`, or when a `spinnerTipsOverride` with `excludeDefault` replaces the built-in tips.